**Code review: advisor tool definition for the planning agent**

This change adds the Claude API advisor tool (beta), which lets the executor model, set by the request's top-level `model`, consult a second model for strategic guidance. The submitted definition:

```json
{
  "type": "advisor_20260301",
  "name": "advisor",
  "model": "claude-opus-5-6",
  "max_tokens": 1500
}
```

**On the basic shape.** `type`, `name` and `model` are correct. The `model` here names the advisor, so Claude Opus 5.6 gives the advice.

**On the advisor choice.** Claude Opus 5.6 requires data retention. Please confirm that the organization running this code meets that requirement. If it doesn't, the API returns `400 invalid_request_error`, and the value should be `claude-opus-5-5`.

**On `max_tokens`.** The pull request description calls 1,500 "the length of the advice". That isn't quite what the field bounds. It limits the advisor's total output on each call, and thinking counts toward it along with text. Check that the number leaves room for both. The advisor is told about the limit: the server puts a remaining-tokens budget block in the advisor's prompt, so that it can shape its output toward the cap.

**On the missing `caching` field.** Leaving it out means that the advisor's prompt is not cached. This agent consults the advisor many times per conversation, so I suggest adding `"caching": {"type": "ephemeral", "ttl": "5m"}`. Each advisor call would then write a cache entry at that TTL, and subsequent calls in the conversation would read the stable prefix. Use `"1h"` for the longer lifetime; `"5m"` is the default.